**One prompt to set up leave tracking**

Eight items are gathered before a leave is logged in the employment-legal plugin from Anthropic's claude-for-legal repository. Claude asks who the employee is, by name or role, with an anonymized answer accepted, and which state they work in, since that determines the applicable rules. It also asks for the leave type, the start date, whether leave is intermittent and the expected return date if known. The last two items are whether and when the designation notice went out and medical certification was requested. All eight are to be asked together rather than one by one, an instruction set by the log-leave skill.